**Am I right that the plugin endpoint in Claude's Analytics API covers invocations as well as installs?**

That's correct. Get Plugin Usage returns both install usage and invocation usage for each plugin on a given day. It is one of the Claude API's organization Analytics endpoints and is called like this:

```
GET /v1/organizations/analytics/plugins
```

Having both in one endpoint means that it reports on plugins being installed and also on plugins being invoked. The results are paginated. `AnalyticsPluginActivity` is the object in the Analytics API that describes per-plugin install and invocation activity for a given day.